**Q: Since the support page is for Claude for Government, I figure it sits inside the FedRAMP boundary. Is it fine to paste sensitive details into the support chatbot so it understands my issue?**

No, don't do that. The Claude Help Center page about getting support for Claude for Government is hosted outside Claude for Government's FedRAMP boundary, even though its subject is the government product. Because of that, sensitive information should not be shared with Anthropic's AI support bot. Write your messages to the bot without those details. The prioritized support path itself is available only to Claude for Government Desktop Org Admins and Tenant Admins.